Amara is reviewing a colleague's shell script that fetches Anthropic's messages to their organization through AWS. The script has a host, a region and credentials, yet nothing in it says which workspace the call belongs to. She wonders whether to tack the ID onto the URL.

The Claude Platform on AWS example for List Review Notices, the beta `GET /v1/compliance/review/notices` endpoint that lists Anthropic's compliance review notices, names the workspace in a request header called `anthropic-workspace-id`. Its value comes from the variable `ANTHROPIC_AWS_WORKSPACE_ID`, and the URL carries no workspace ID.

```bash
curl https://aws-external-anthropic.$AWS_REGION.api.aws/v1/compliance/review/notices \
    -H 'anthropic-version: 2026-10-21' \
    --aws-sigv4 "aws:amz:$AWS_REGION:aws-external-anthropic" \
    --user "$AWS_ACCESS_KEY_ID:$AWS_SECRET_ACCESS_KEY" \
    -H "x-amz-security-token: $AWS_SESSION_TOKEN" \
    -H "anthropic-workspace-id: $ANTHROPIC_AWS_WORKSPACE_ID"
```

Amara asks for that last line to be added. The examples of this endpoint for `api.anthropic.com` and for Google Cloud (Anthropic managed) don't include this header.